**Quick one: is a refused Claude API request a freebie as far as rate limits go?**

No. When a safety classifier (a check that runs on requests and responses) declines a request, that request counts against your rate limits. The rule is the same for billed and unbilled refusals, so a refusal that cost nothing has still used capacity.

This usage is easy to overlook, because a refusal comes back as HTTP 200 with `stop_reason` set to `refusal` and never appears as an error. When you estimate traffic for a model with classifier refusals, such as Claude Opus 5.6, count refused requests along with answered ones. Resending to the same model is a poor use of the limit, since it usually declines the same request again.